**Review Checklist for an algorithmic-art HTML Artifact**

This checklist tests an interactive artwork against the algorithmic-art skill, the set of instructions in Anthropic's anthropics/skills repository that Claude follows when making p5.js generative art.

**Packaging**
- The p5.js reference, algorithm, parameter controls and UI all sit in one HTML file.
- The file runs straight away in claude.ai artifacts or any browser and needs no setup.
- Nothing is external and nothing is imported, except p5.js from its CDN.

**Structure**
- p5.js 1.7.0 is loaded from cdnjs with this tag:

```html
<script src="https://cdnjs.cloudflare.com/ajax/libs/p5.js/1.7.0/p5.min.js"></script>
```

- Styling appears in an inline `<style>` block.
- The body has a `canvas-container` div and a `controls` div.
- An inline `<script>` contains the parameter objects, classes, functions, `setup()`, `draw()` and UI handlers.

**Seed navigation**
- The current seed number is visible.
- "Previous" and "Next" step through seeds, and "Random" selects a random one.
- An input field lets the user jump to a chosen seed.
- If the user asked for variations in bulk, 100 were generated from seeds 1-100.

**Parameter markup**
- The count of `control-group` divs equals the count of parameters, and each matches this shape:

```html
<div class="control-group">
    <label>Parameter Name</label>
    <input type="range" id="param" min="..." max="..." step="..." value="..." oninput="updateParam('param', this.value)">
    <span class="value-display" id="param-value">...</span>
</div>
```

**Colors**
- A Colors block with color pickers is present only if users are meant to control the palette.
- The block is absent when the artwork is monochrome or relies on fixed colors.